**Default model** is a model choice that a scheduled task can be saved with in Claude Desktop on third-party (3P). After an administrator changes the default by putting another model first in `inferenceModels`, such a task can run on the new model from its next run, and that can cost more. In the Claude tab, the task follows the user's own model choice unless `alwaysStartWithDefaultModel` is `true`. So if the default change leaves the user's choice in place, the task keeps its model. Picking a specific model in the task holds it on that model.